Code Review for Claude Code, which reviews GitHub pull requests for Team and Enterprise plans, connects to a self-hosted GitHub Enterprise Server (GHES) over the internet. That connection path sets a network requirement: the GHES hostname must resolve to a publicly routable IP address. An internal address or a private network address won't work, and setup in that case produces the "Public cannot be private" error.